**Q: We run Claude on Google Cloud, the Anthropic managed kind. I figured the URL for updating a telemetry destination would have my region in the hostname like AWS does. How is it built?**

Not that way. On Google Cloud (Anthropic managed), the host is `claude.googleapis.com` and the location in the path is `global`:

```
https://claude.googleapis.com/v1/projects/$ANTHROPIC_GOOGLE_CLOUD_PROJECT/locations/global/claudeOrganization/invoke/v1/organizations/telemetry_destinations/$DESTINATION_ID
```

Read it in two halves. The first half names your project and ends with the `claudeOrganization/invoke` segment. The second half is the ordinary Claude API path, `/v1/organizations/telemetry_destinations/` plus the destination's `tdst_...` ID. That is why `v1` appears twice, and both belong in the URL. You POST to it to change the settings, state or workspace coverage of the destination, which is the OTLP/HTTP endpoint receiving your OpenTelemetry spans.